About 50KB of building-code text rides along with each call that a deck-design app makes to Claude, while the homeowner's question is rarely longer than a sentence. Nearly everything the app sends is identical from one request to the next, and the developer is paying full price for it each time.

When many requests share the same context, the Claude API cost strategy to choose is prompt caching. The large document goes in the `system` prompt, the short request goes in `messages`, and a top-level `cache_control` turns on automatic caching of the last cacheable block. In the TypeScript SDK:

```typescript
const response = await client.messages.create({
  model: "claude-opus-5-6",
  max_tokens: 16000,
  cache_control: { type: "ephemeral" },
  system: largeDocumentText, // e.g., 50KB of context
  messages: [{ role: "user", content: "Summarize the key points" }],
});
```

The first request costs the full amount. Later ones are cheaper for the cached portion, roughly 90% as a rough guide, though cache read prices differ by model.